**Five rewrites of the same sentence**

Oluwaseun has spent an afternoon on the prompt behind his car-repair shop's status updates. He changed "Write an update" to "Compose a concise update", then to "Please draft an excellent update", and the replies from Claude on Claude Platform still need editing before his app can send them.

Swapping verbs and adjectives adds no information. What an app gets back from Claude depends mostly on what the prompt puts in, so the missing facts come first and any rewording comes later.

His prompt never gives the shop's name or phone number, never says the update is a text to a customer, and never says what it should cover. He should add those as context, output format and constraints, send the prompt again, and only then consider polishing the phrasing.